**What format does `organization_id` take on Get Connector, and how do I tell the 400 and 404 cases apart?**

On `GET /v1/organizations/connectors/{connector_id}`, part of the Claude API's beta Connectors API for Claude Enterprise organizations, `organization_id` accepts either the organization's UUID or its `org_`-prefixed ID. A value in neither format returns a 400. For a `read:compliance_org_data` or `read:org_audit` key created for all of a parent organization's linked organizations, a 404 comes back when the organization is not a child of the key's parent, or when the Connectors API is not available in that organization. Other keys get a 404 for any organization except their own.